**User profile header: same on Amazon Bedrock and Claude Managed Agents?**

*I was told `anthropic-user-profile-id` works everywhere Claude runs.*

Those two are exceptions. A user profile ID identifies which of your end customers a request is made for, and on the Claude API it travels in the `anthropic-user-profile-id` header. Amazon Bedrock expects the ID in the request body instead of that header, so code that targets Bedrock has to place it there. Claude Managed Agents sessions ignore user profile IDs, so supplying one has no effect on a session.